**Does it really matter if blank outputs and "nothing found" share a label in a Claude API eval? Both mean zero findings.**

It matters, because the shared label stops the eval from telling a working system from a dead one. Picture two runs over the same inputs. In the first, the system examines every input carefully and reports that it found nothing. In the second, the runner is completely broken and errors on every input. If the grader files "no answer" and "negative answer" under one label, both runs earn an identical score. Give failures to answer (empty, crashed, truncated or unparseable output) a label separate from an asserted negative, especially in detection, classification and retrieval evals where "none" is a valid answer.